**Q: If I ask Claude Science to tweak a plot, will it redo the whole thing from scratch? I'd hate to lose my earlier version.**

It edits instead of regenerating, and the earlier version is kept. You can click directly on a figure to drop an annotation, or ask in plain language, for example to make the axis log scale, drop the gridlines or run it again without the outliers. The Claude Science agent reads the exact code that produced the artifact and edits that code surgically.

Every version is saved with its provenance intact. To compare two approaches, fork the session from any point and explore them in parallel, and the original thread remains available.